Claude's previous answer does not need converting before it joins the history of a Rust conversation. With the beta Anthropic Rust SDK, the reply from one `create(&params)` call is appended to the request parameters directly, followed by the user's next turn:

```rust
let reply = client.messages().create(&params).await?;
let params = params
    .add_message(reply)
    .add_message(MessageParam::user("Tell me more."));
```

A second `client.messages().create(&params).await?` then continues the exchange. One method, `add_message()`, handles both additions.